### Refreshing credentials for a failed teleport

Stale credentials and a mismatched account are the two things to rule out when Claude Code refuses to connect you to a cloud session through `claude --teleport`. The connection token does not last long, so renew your sign-in on your own machine and then try connecting again:

```text
/login
```

Also confirm that the session belongs to the account you are currently signed in to. These steps apply when `--teleport` reports `Access denied` or `Remote Control session expired`.